**Q: Our contracts team redlines everything in Word. Which Claude for Legal skills can we use without leaving the document?**

In Anthropic's claude-for-legal repository, every skill that touches contracts is authored to work in the Claude for Word sidebar, and its output mode is tracked changes. The list is:

- `commercial-legal:review`, which handles vendor agreements, NDAs and SaaS subscriptions
- `commercial-legal:amendment-history`
- `ip-legal:ip-clause-review`
- `ai-governance-legal:vendor-ai-review`
- `privacy-legal:dpa-review`
- the diligence extraction in the `corporate-legal` plugin

In each identifier, the part before the colon names the practice-area plugin that supplies the skill. The markup is still a draft for attorney review rather than legal advice, as is every output from these plugins.